**I learned to append every assistant response to the history, no exceptions. Does that hold for async tool loops that also use server tools?**

There is an exception in the Claude Messages API. It applies when two things are true of a response. First, it has an unfinished server tool or MCP connector call, meaning a `server_tool_use` or `mcp_tool_use` block whose `id` no later block in the response uses as `tool_use_id`. Second, its `stop_reason` is neither `pause_turn` nor `tool_use`; `max_tokens` is one such value.

Omit that response from `messages` when you build the next request. If you use prompt caching, expect a possible cost: a late result (one delivered afterward for an earlier async call) sent after a left-out response can invalidate the cache from the previous result on.